An invoice reconciliation agent was tuned for an older model. Its prompt says "include a final verification step for any non-trivial task" and "use a subagent to verify," and the harness (the code that runs the agent loop) adds one more checking stage at the end. On Claude Opus 5, the logs show the same totals being checked repeatedly while token use climbs.

The fix is to delete those lines. Claude Opus 5 verifies its own work without being told to, so explicit verification instructions cause over-verification. Removing them cuts wasted tokens with no loss in quality. Legacy harness scaffolding that adds separate verification steps has the same effect on Claude Opus 5, so the developer should remove the extra checking stage along with the two prompt lines.